**The Owner's role under the unified HIPAA configuration in Claude Code**

An Owner decides which domains Claude Code cloud sessions can reach when the organization has the unified HIPAA configuration applied. If a session can't reach a domain, such as a package registry, ask an Owner to allow it. Send the domain, the environment your sessions run in, and the matching procedure. There is one procedure for **Default** and other personal environments and another for shared environments.